A developer on a finance team wants only the most serious costing problems, and only of one kind, and is about to type the filter in capital letters. The tres-cost-basis skill in the TRES Finance plugin for Claude Code warns against both habits when using the `financialIssue` query, which lists problems found during cost basis calculation.

Filter values must be lowercase because the API uses the values stored in the database. The `severity` argument therefore takes `"high"`, `"medium"` or `"low"`:

```json
{"limit": 50, "offset": 0, "severity": "high"}
```

For narrowing by kind, the skill says not to filter by `type` in the query at all. That filter relies on internal DB values that may not match the display names. The skill's approach is to fetch all issues and then filter or group them when presenting the results.